**How to list the details Claude should extract from a sublease agreement (Python)**

A legal document has no single correct summary. When Claude gets no clear direction, it can be hard for it to determine which details belong in the result. The fix comes before the build: identify the specific information that the summary has to contain.

1. Choose the categories that matter for the document type. For a sublease agreement, an example set has six: parties, property, term and rent, responsibilities, consent and notices, and special provisions.
2. Under each category, name the sub-items. "Term and rent", for instance, covers the start date, end date, monthly rent and security deposit.
3. Write the result as a Python list of strings called `details_to_extract`. Each string gives the category first and its sub-items in parentheses.

```python
details_to_extract = [
    "Parties involved (sublessor, sublessee, and original lessor)",
    "Property details (address, description, and permitted use)",
    "Term and rent (start date, end date, monthly rent, and security deposit)",
    "Responsibilities (utilities, maintenance, and repairs)",
    "Consent and notices (landlord's consent, and notice requirements)",
    "Special provisions (furniture, parking, and subletting restrictions)",
]
```

4. Decide on the layout of the output. Claude can generate structured summaries that follow a predetermined format, so the six categories above can serve as the six parts of every sublease summary.

Summaries standardized this way let a legal professional grasp the key points of each agreement quickly. They also make comparison between documents easier, since the rent terms of one sublease sit in the same position as the rent terms of the next, and they aid comprehension where the original wording is dense or technical.